**Which Go type should I check for to spot compaction in a Claude beta response, and is there anything to be careful about once I have it?**

Check for `anthropic.BetaCompactionBlock`. When compaction happens (a Claude API beta enabled with `compact-2026-01-12`), the response from `client.Beta.Messages.New` can contain a content block of that type. Loop over `resp.Content` and type-assert the value returned by `block.AsAny()`:

```go
for _, block := range resp.Content {
    if _, ok := block.AsAny().(anthropic.BetaCompactionBlock); ok {
        fmt.Println("compaction block")
    }
}
```

The loop discards the block's value with `_` and prints only a fixed label. That is deliberate: the block's summary can hold secrets, so it must not be written to logs or displayed to users.